**New to the Claude API here. I uploaded a test file with the Python SDK. How do I get rid of it?**

Call `client.files.delete` with the file's ID string. That ID is the `id` attribute on the object you got back from `client.files.upload`.

```python
import anthropic

client = anthropic.Anthropic()

client.files.delete("file_011CNha8iCJcU1wXNR6q4V8w")
```

If the upload result is still in a variable named `uploaded`, then `client.files.delete(uploaded.id)` does the same job. Files in the Claude Files API persist until you delete them or until an optional expiry set at upload, and an organization has 1 TB of total storage. Deleting costs nothing. Use SDK 0.124.0 or later, where `client.files` takes no beta header.